A backend developer at a furniture retailer is wiring up a support tool in which a staff member views the same web page as a shopper. She needs to tell the two participants apart and wonders which value marks which side.

The `zoom-cobrowse-sdk` skill, part of the partner-built Zoom plugin in the GitHub repository anthropics/knowledge-work-plugins, calls this the Zoom Cobrowse SDK's "two roles pattern." The customer uses `role_type=1`, and the agent uses `role_type=2`. In her case the shopper is role 1 and the staff member is role 2.

The skill explains the architecture in `concepts/two-roles-pattern.md` and covers `role_type` alongside token claims in `concepts/jwt-authentication.md`. It also warns that the JWT `app_key` claim takes the SDK Key, and that using the API Key there is a common mistake.